**Q: How do I tell whether Claude wants to run my tool or just answered? Should I scan its text for the tool's name?**

There is no need to scan text. The Claude Cookbook Pydantic tool use recipe (April 12, 2024, Python SDK) checks the `stop_reason` of the message returned by `client.messages.create`. When it equals `"tool_use"`, the code finds the content block of type `tool_use`, which holds the call:

```python
if message.stop_reason == "tool_use":
    tool_use = next(block for block in message.content if block.type == "tool_use")
    tool_name = tool_use.name
    tool_input = tool_use.input
    # run the tool, then send the result back using tool_use.id
else:
    response = message
```

The block's `name` says which tool to run, `input` holds the arguments, and `id` is used when returning the result. For any other stop reason, the recipe treats that first message as the final response.